Click near the top of the background and the sparkle appears near the bottom. A student building a Claude Code mod (a plugin with JavaScript hooks) for the Desktop app's Code tab has hit a flipped axis. In the `ui.pointer` click event, `e.x` and `e.y` run from `0` to `1` starting at the backdrop's top left. In the shader file, the GPU code that colors each pixel, `pixel.uv` has the same scale but starts at the bottom left. To draw at the click, he sends `e.x` and `1 - e.y` through `values`:

```javascript
on('ui.pointer', async ($, e, next) => {
  cx = e.x
  cy = 1 - e.y
  $.ui.invalidate('ui.render')
  return next(e)
})
```

His `Shader` element passes `values: { cx, cy }`, and the shader declares `values({ cx: [0, 1], cy: [0, 1] })`. `Shader` requires Claude Code v2.1.326 or later in the Code tab.